**Q: If I block a domain in web search for my `anthropic_beta_bedrock_agent`, its subdomains get blocked too, correct?**

Correct. The `blocked_domains` attribute, a list of strings in the `tools.agent_toolset_20260401.configs.web_search` block of this Anthropic Terraform provider resource, makes web search never return results whose host is a listed domain or a subdomain of one.

```terraform
web_search = {
  blocked_domains = ["ads.example.com"]
}
```

Here, results hosted on `ads.example.com` are excluded, and so are results on any of its subdomains, which need no entries of their own. Be aware that `blocked_domains` cannot be combined with `allowed_domains`, the attribute that restricts results to listed domains. For this Managed Agents agent on Amazon Bedrock, you choose either a block list or an allow list.